Work that an agent can finish without going online calls for both web tools to stay off in Claude Managed Agents (beta), and enabling them is reserved for jobs that need the web. In Anthropic's Rust SDK each tool has a separate switch, so the toolset gets one config for fetching and another for searching: `BetaManagedAgentsWebFetchToolConfigParams` and `BetaManagedAgentsWebSearchToolConfigParams`, each set to `.enabled(false)`.

```rust
let toolset = BetaManagedAgentsAgentToolset20260401Params::new()
    .add_config(BetaManagedAgentsWebFetchToolConfigParams::new().enabled(false))
    .add_config(BetaManagedAgentsWebSearchToolConfigParams::new().enabled(false));
```